A biostatistician wants to check the equations behind a forecast, while his clinical colleague only wants to follow the reasoning. Both are reading the same report from the clinical-trial-forecast skill in Anthropic's anthropics/life-sciences repository, and its report style guide sends them to different parts. The colleague reads the narrative, which follows the stages of the skill's Monte Carlo simulation model and shows the data and the modelling choice behind each adjustment. The guide requires that narrative to be an argument told in prose, with tables holding the numbers and figures in support. It must not be a table of numbers with connective fragments between them. The statistician turns to the appendix, which carries the exact mathematics, parameters, scenarios and validation.